# Code Review: A Message Batch Result Reader (Claude API, Rust SDK)

A pull request added this loop for reading Message Batches API results. `batches` is the handle from `client.messages().batches()`, and `prompts` is the list from which the requests were built.

```rust
let mut results = batches.results(&batch.id).await?;
let mut i = 0;
while let Some(line) = results.try_next().await? {
    if let MessageBatchResult::Succeeded(result) = line.result {
        println!("{}: {}", prompts[i], result.message.text());
    }
    i += 1;
}
```

**Keep:** The stream handling is correct. `results` opens the stream and `try_next()` pulls one line at a time, each with a `custom_id` and a `result`.

**Blocking: matching by position.** The counter `i` assumes that the first line answers the first prompt. Batch results arrive in any order, so this can attach Macbeth's summary to Hamlet's prompt. Use `line.custom_id`, the label set on each request.

**Blocking: trusting `Succeeded`.** That variant can hold a message that was refused or cut off. Inspect `result.message.stop_reason` and print the text only for `Some(StopReason::EndTurn)`, the normal completion.

**Blocking: silent drops.** `if let` discards every other variant of `MessageBatchResult`. `Errored` carries an `error`, and the remaining cases, canceled or expired, identify themselves through `.kind()`.

Suggested loop body:

```rust
let id = line.custom_id;
match line.result {
    MessageBatchResult::Succeeded(result) => match &result.message.stop_reason {
        Some(StopReason::EndTurn) => println!("[{id}] {}", result.message.text()),
        other => eprintln!("[{id}] Stopped: {other:?}"),
    },
    MessageBatchResult::Errored(result) => {
        eprintln!("[{id}] {:?}", anthropic::ErrorEvent::from(&result.error).kind());
    }
    other => eprintln!("[{id}] {}", other.kind()),
}
```